**Q: My impression is that Claude's Agent Skills are meant for quick one-off questions. Is that right?**

That isn't how Anthropic positions them. Its on-demand webinar "Agent Skills: Transform Claude from Assistant to Specialized Agent" names three situations in which to use Skills: specialized tasks, repeatable workflows, and complex multi-step processes. Skills, in the webinar's account, are reusable and encode an organization's own workflows and expertise, which points toward work that comes up repeatedly. Two examples mark the range it gives: customer prep work and enterprise document creation. The webinar presents both as tasks that used to take hours and that Agent Skills can automate.